**What is `advisor_20260301`?**

*Saw this string in a Claude API request log. What is it, is it stable, and does my app need a handler for it like our weather tool?*

`advisor_20260301` is the tool type of the advisor tool, whose `name` is `advisor`. The feature is in beta. It is a server-side tool, unlike a user-defined tool such as your weather lookup.

Its job is to let the model handling the request, called the executor, receive strategic guidance from a more intelligent model, called the advisor, in the middle of generation. The definition names that advisor:

```json
{"type": "advisor_20260301", "name": "advisor", "model": "claude-opus-5-5"}
```

The executor is the request's top-level `model`. The advisor must be at least as capable as the executor, or the request returns `400 invalid_request_error`.